# Worked example: reading a List Federation Rule Workspaces response

An administrator wants to know where one federation rule is enabled, and calls the Claude API endpoint List Federation Rule Workspaces with an `org:admin` OAuth access token. The rule's ID goes into the only path parameter, the string `federation_rule_id`, in `GET /v1/organizations/federation_rules/{federation_rule_id}/workspaces`.

A 200 response with one entry looks like this, with placeholder values in the ID and name fields:

```json
{
  "data": [
    {
      "created_at": "2024-10-30T23:58:27.427722Z",
      "created_by_actor_id": "created_by_actor_id",
      "federation_rule_id": "federation_rule_id",
      "type": "federation_rule_workspace",
      "workspace_id": "workspace_id",
      "workspace_name": "workspace_name"
    }
  ],
  "next_page": null
}
```

At the top level there are two keys. `data` is an array whose elements are `FederationRuleWorkspace` objects. `next_page` is declared as string or null, and for this endpoint it is `null` on every call.

The entry shown has six fields. `workspace_id` and `workspace_name` are the ones the administrator came for. `federation_rule_id` appears in the item as well as in the URL. `type` has the value `"federation_rule_workspace"`, `created_at` is a timestamp, and `created_by_actor_id` completes the set.

One check remains before the administrator can call the answer complete. The array holds only explicit per-workspace enablements. If the rule has `applies_to_all_workspaces`, or if it is tied to a legacy single `workspace_id`, that information lives on the federation rule, and the administrator has to inspect those two fields there.